**Selecting Claude Opus 5.5 for a LlamaIndex pipeline**

To have Claude Opus 5.5 act as the language model in a Python LlamaIndex application, pass its model ID, `claude-opus-5-5`, when building the LLM object. The Claude Cookbook does this in its March 1, 2024 recipe on splitting multi-document queries into sub-questions (SubQuestionQueryEngine). The line is `llm = Anthropic(model="claude-opus-5-5")`, and the class it relies on comes from LlamaIndex's own module path through `from llama_index.llms.anthropic import Anthropic`.